Restarting the server of Anthropic's copilot-kit-ag-ui quickstart begins fresh Managed Agents sessions and leaves the earlier ones undeleted. This follows from the store that maps AG-UI threads to sessions, which is the bounded, in-memory default of the `@ag-ui/claude-managed-agents` adapter. The only addition, made in `index.ts`, is a wrapper that logs each new session's Console trace URL. By the quickstart's own account the arrangement suits a demo and not production. For lasting storage, the adapter can be given a persistent `sessionStore`.